Disconnecting a Slack workspace from Claude Tag has no endpoint in the Claude Tag API, the beta interface for Claude Enterprise organizations, and it is not the only change missing there. When manual edits are also being blocked, the way forward is for an organization owner to disable Claude Tag read-only mode. No change is refused by the mode during the gap, which lasts until an owner re-enables it.